**Q: I type follow-up messages while Claude Code is still working and they just sit in a queue. Can I force them through right away?**

Yes. Claude Code 2.1.275 (September 17, 2026) added a send-now key for this case. Press ctrl+enter, or use the alternative sequence ctrl+x ctrl+s. Either one interrupts the turn that Claude is in the middle of and sends every queued message at once, so the current work is cut short instead of finishing first.

The same release added a visual cue: messages that you have sent or queued appear in gray until the model receives them. To confirm which version you have installed, run `claude --version`.